A logistics software vendor deploys its Claude assistant on whichever cloud each customer uses, with several models in rotation. The lead developer asks where the code for declined requests has to exist.

The relevant topic is refusals and fallback. A refusal is a response with `stop_reason` set to `refusal`, and fallback sends the request to another model. They apply to `claude-fable-5-2`, `claude-mythos-5-2`, `claude-fable-5-1`, `claude-mythos-5-1`, `claude-fable-5`, `claude-mythos-5`, `claude-opus-5-6`, `claude-opus-5-5`, `claude-opus-5`, `claude-sonnet-5-6`, `claude-sonnet-5-5` and `claude-haiku-5-5`.

Support is listed as stable on the Claude API, Amazon Bedrock, Amazon Bedrock (bedrock-runtime), Claude Platform on AWS, Claude Models on Google Cloud (both Anthropic managed and Google managed) and Microsoft Foundry. Any deployment that pairs one of those models with one of those platforms should check for refusals. Server-side fallback and client-side fallback, two specific ways to retry, are in beta.